**Where a Claude Tag credential can travel**

In an Anthropic-hosted environment, a Claude Tag credential, which lets Claude reach an external system from Slack, travels only to the hosts you named when you added it. You can narrow it further in three ways: to one host, to one path prefix, or to read-only methods. The named-hosts guarantee is stated for Anthropic-hosted environments; sessions behind a self-hosted Agent Proxy are a separate case.